**Side-by-side comparison: a non-beta call and a compaction call in one C# file**

Some programs use both client paths of the Anthropic C# SDK. The example counts tokens on the non-beta path and then sends a request with compaction, which is a beta feature and therefore available through `client.Beta.Messages.Create`. The names below are those of package 13.1.0.

| | Non-beta path | Beta path with compaction |
|---|---|---|
| Client member | `client.Messages` | `client.Beta.Messages` |
| Namespace | `Anthropic.Models.Messages` | `Anthropic.Models.Beta.Messages` |
| Request class under the alias below | `NonBeta.MessageCreateParams` | `MessageCreateParams` |
| Response block type | `NonBeta.ContentBlock` | `BetaContentBlock` |
| Required `Betas` entry | not applicable | `compact-2026-01-12` |

```csharp
using Anthropic.Models.Beta.Messages;
using NonBeta = Anthropic.Models.Messages;

NonBeta.MessageTokensCount count = await client.Messages.CountTokens(
    new NonBeta.MessageCountTokensParams
    {
        Model = "claude-opus-5-6",
        Messages = [new NonBeta.UserMessageParam { Content = "Hello" }],
    });

BetaMessage resp = await client.Beta.Messages.Create(new MessageCreateParams
{
    Model = "claude-opus-5-6",
    MaxTokens = 16000,
    Betas = ["compact-2026-01-12"],
    ContextManagement = new BetaContextManagementConfig
    {
        Edits = [new BetaCompact20260112Edit()],
    },
    Messages = messages,
});
```

The alias decides how bare names resolve: an unqualified name comes from the beta namespace, and the `NonBeta.` qualifier reaches the other one. That covers more than the request class, since `Speed`, `Display`, `Effort` and helper unions like `Tool` and `ContentBlock` are also unprefixed in the beta namespace. A bare `ContentBlock` in this file names the beta helper union, which is still not the element type of a beta reply. The reply is a `BetaMessage`, and its blocks are `BetaContentBlock` values that code narrows with `TryPick*` calls.